# Code review: a full-screen control for an MCP App view in Claude

The submitted TypeScript uses the MCP Apps SDK in the script of a view, one rendered instance of the app's UI in Claude on the web or Claude Desktop:

```ts
await app.connect();
setTimeout(() => app.requestDisplayMode({ mode: "fullscreen" }), 1000);
expandButton.addEventListener("mousedown", (e) => e.preventDefault());
layOut();
```

**The timer can't work.** Claude refuses `fullscreen` without a recent click or key press in the view, which rules out timers and requests on load.

**Drop the `mousedown` cancellation.** The view needs focus for the request, so a button that requests `fullscreen` must leave `mousedown` alone.

**Keep the button, but gate it.** The view's own button matters in conversations without the side panel, where a request from a click or key press opens the view full screen if Claude offers that mode. Show it only when `hostContext.availableDisplayModes` includes `fullscreen`. A chat in its own Claude Desktop window lists only `inline`.

**One layout pass is too few.** After a granted request, `mode` comes back as `fullscreen`, the view moves, and host context changes deliver the new `displayMode` and size. A refusal returns the existing mode with no move. Dragging the panel's edge or narrowing the window also changes the size, so lay out on every `hostcontextchanged` event.

Revised version, which needs `@modelcontextprotocol/ext-apps` 1.4.0 or later for `app.addEventListener`:

```ts
function layOut() {
  const context = app.getHostContext();
  const canExpand = context?.availableDisplayModes?.includes("fullscreen") ?? false;
  expandButton.hidden = !canExpand || context?.displayMode === "fullscreen";
}

app.addEventListener("hostcontextchanged", layOut);
expandButton.addEventListener("click", async () => {
  const { mode } = await app.requestDisplayMode({ mode: "fullscreen" });
  console.log(`Claude set the display mode to ${mode}`);
});

await app.connect();
layOut();
```